**Q: When Claude Duet buys something through Link, the store never gets my actual card number. Correct?**

Correct, when you pay that way. For purchases, Anthropic's Claude Duet agent pays with a one-time card from a wallet like Link from Stripe. That card is limited to the merchant and the amount of the purchase in question. You see the item and the total, and you approve the purchase in your Link app. Anthropic states that with this method your real card number isn't shared. Paying is also among the steps that a "don't ask me again" rule does not cover, no matter how often you have approved it.